Meaningful integration of AI into teaching rests on three kinds of knowledge that an educator holds: disciplinary, pedagogical, and assessment expertise. Knowing a field's core values, its methods, and its ways of thinking is what disciplinary expertise means here, and an educator needs it to find a way through AI disruption. This position comes from "AI's impact and your discipline", a lesson in Claude Academy's teaching AI Fluency course.